**Q: Need a Claude Code teammate to stay active until `dist/output.js` exists. Script?**

Attach a script like this to the `TeammateIdle` hook event, which fires when an agent team teammate is about to go idle after its turn:

```bash
#!/bin/bash

if [ ! -f "./dist/output.js" ]; then
  echo "Build artifact missing. Run the build before stopping." >&2
  exit 2
fi

exit 0
```

If the file is absent, the script prints its message to stderr and exits with code 2. The teammate gets that message as feedback and carries on working. Once `./dist/output.js` is present, the script exits 0 and the teammate is allowed to go idle. `TeammateIdle` has no matcher support, so the check runs on every occurrence of the event.